**The `docs://documents` resource**

In the example application from Claude Academy's Vertex AI course, `docs://documents` is the Model Context Protocol (MCP) resource that supplies document names. A resource is data that an MCP server exposes for clients to read. The MCP client reads `docs://documents` from the server and returns the names to the application code. The code needs that list for autocomplete when a user references a document with the "@" sign, as in "@report.pdf".